A developer at a publishing house has a nightly job that launches Claude Code as a subprocess. The job's trace and Claude Code's trace show up as two separate trees, and she wants a single one.

Claude Code's beta tracing accepts inbound W3C trace context in Agent SDK sessions and in non-interactive sessions started with `claude -p`. When starting each interaction span, it reads `TRACEPARENT` and `TRACESTATE` from its own environment. Her job puts its active context in those variables for the subprocess:

```bash
# JOB_TRACEPARENT is her own variable holding the job's active context
TRACEPARENT="$JOB_TRACEPARENT" claude -p "Check the chapter links"
```

The `claude_code.interaction` span then becomes a child of the job's span. Testing this in an interactive session won't work, because interactive sessions ignore inbound `TRACEPARENT` to avoid inheriting ambient values from CI or container environments.